Over a year, everyone on Devon's mobile team has added a paragraph or two to the project's instruction files for Claude. Devon, the team lead, suspects that some have grown too long but does not know which ones, or what to cut.

The Long Session plugin on the Claude marketplace includes a component named `budget` for this question. It checks CLAUDE.md, rules, skills and other configured files against their size budgets, meaning the size limits set for those files. For any file that is over its budget, it suggests how to trim it. Devon therefore gets two things from `budget`: an answer about which files exceed their limits, and suggestions for bringing them down. The check is not limited to CLAUDE.md, since rules, skills and other files that have been configured are measured as well.